"Tool use with Claude" is a module of the Claude Academy course "Claude with Google Cloud's Vertex AI". It has lessons on tool functions, tool schemas, handling message blocks and sending tool results. From there it covers multi-turn conversations with tools and using multiple tools, then the batch tool, tools for structured data, the text edit tool and the web search tool.